**Q: Where does Anthropic tell retailers to begin with AI? I assumed step one would be picking tools.**

A: Tool selection is not the starting point. Step 1 of Anthropic's Enterprise AI Transformation Guide for Retail is titled "Lay the foundation," and it says that driving enterprise-wide AI transformation starts with proactive organizational groundwork. That groundwork has two parts. The first is stakeholder alignment, meaning getting the merchandising, marketing, operations and technology teams to support the effort. The second is governance: frameworks that cover customer data privacy and brand standards. In the guide's view, a retailer lays its foundation by lining up people across those teams and setting rules for how AI handles customer data and represents the brand.